**Q: `rm` on `/mnt` itself in Claude Code: mounted drive prompt or something else?**

Something else. For an `rm` on `/Volumes`, `/media`, or `/mnt` itself, Claude Code shows the critical path reason:

```text
Dangerous rm operation on critical path: <path>
```

This applies whether the `rm` is recursive or not. Critical paths are the directories that Claude Code protects from `rm` and `rmdir`, and they include every direct child of the filesystem root. The other reason, `Dangerous rm operation on mounted drive path: <path>`, is for listed paths such as `/mnt/c` or `/Volumes/USB/build` when they are the target of a recursive `rm` or a `/*` removal.